**How to onboard a teammate to Claude in your Google Cloud project**

A new engineer needs four things from you: the name of the offering, the right IAM (Identity and Access Management) role, the right console and the owner of the rate limits.

**Step 1: Name the offering.** Claude is available through a Google Cloud project in two forms. Anthropic operates the Claude API in Claude Models on Google Cloud (Anthropic managed). Google operates the models within Google Cloud's Agent Platform in Claude Models on Google Cloud (Google managed).

**Step 2: Grant access.** The engineer authenticates with Google Cloud credentials for either offering, and Application Default Credentials work for both. The roles are not shared:

- The Anthropic managed offering has `roles/claude.admin`, `roles/claude.user` and `roles/claude.viewer`.
- The Google managed offering relies on Agent Platform IAM roles.

If your team uses both offerings, grant access to each one separately.

**Step 3: Show the console.** An engineer on the Anthropic managed offering finds it in the Google Cloud console as the option labeled **Anthropic managed**. Management happens in the Claude Console at `platform.claude.com`, which is opened from the Google Cloud console. An engineer on the Google managed offering finds Claude models in Model Garden and stays in the Google Cloud console to manage them.

**Step 4: Explain who manages rate limits.** On the Anthropic managed offering, Anthropic does. On the Google managed offering, Google Cloud does. Write this down in the team's runbook next to the offering's full name, because both offerings run through the same kind of project and are easy to confuse.